**`com.anthropic:anthropic-java:3.27.0` as the tracing baseline**

`com.anthropic:anthropic-java:3.27.0` marks the lowest version to which an existing declaration of the Anthropic Java SDK should be updated for OpenTelemetry tracing; later versions are fine. In Gradle:

```kotlin
implementation("com.anthropic:anthropic-java:3.27.0")
```

Where the application lacks the OpenTelemetry SDK, the build also gains `io.opentelemetry:opentelemetry-sdk` and `io.opentelemetry:opentelemetry-exporter-logging`, both at the newest version on Maven Central, so that spans can be printed to the console.